Jonas works on a sailing club's booking app and prefers to spell out every property of a function's arguments himself in Go, with nothing generated from tags. After switching approaches, his line beginning `weatherTool, err :=` no longer matches what the call gives back.

For full control over the schema, the Anthropic Go SDK offers `toolrunner.NewBetaTool`, which accepts an explicit `anthropic.BetaToolInputSchemaParam` between the description and the handler. It differs from `NewBetaToolFromJSONSchema` and `NewBetaToolFromBytes` in one detail that explains Jonas's problem: it returns only the tool, with no error value.

```go
weatherTool := toolrunner.NewBetaTool(
	"get_weather",
	"Get current weather for a city",
	anthropic.BetaToolInputSchemaParam{
		Properties: map[string]any{
			"city": map[string]any{
				"type":        "string",
				"description": "The city name",
			},
		},
	},
	handler,
)
```

In this call, `handler` is the function that executes the tool, and `Properties` maps each input name to its schema.